According to Anthropic's guide "How to prepare for AI-driven code modernization projects," the main challenge in initiating a project is usually building consensus and commitment among the teams that own the system and those that depend on it. Agentic coding tools like Claude Code have shortened timelines, but budgets are still hard to estimate, which leads to inertia. Building the business case and setting goals, often at the leadership level, makes this easier. It also anchors tradeoffs in the certificate (conditions for a correct change) and the promotion policy (the path to production). The risk of not modernizing is the counterweight in disputes over how much risk a change can carry.